`content_too_large` is an error code of the Claude API's web fetch tool with two triggers. The first is a fetched PDF that would push the request past the PDF page or size limits. PDFs and images already in the conversation count toward those limits, so removing them can let the fetch go through. The second is content other than text, HTML or PDF, such as a ZIP file, that doesn't fit in the context window.